**Q: Is there a command in Anthropic's financial-services repo for writing up the morning meeting note? Where does it live, and do I need to pass it anything?**

Yes. The equity-research vertical plugin in the GitHub repository anthropics/financial-services includes a slash command called `morning-note`. Its definition is the Markdown file `plugins/vertical-plugins/equity-research/commands/morning-note.md`, which opens with this front matter:

```yaml
---
description: Draft a morning meeting note
argument-hint: ""
---
```

The `description` field gives the command's purpose as "Draft a morning meeting note". The `argument-hint` field is an empty string, so the file suggests no argument to supply. In this repository, a vertical plugin is a bundle of skills, slash commands and data connectors for one financial-services vertical, and these plugins can be installed on their own.